`zoom_sdk.h` is where the Zoom Windows Meeting SDK's singleton tree begins. According to the singleton hierarchy guide in the partner-built Zoom plugin (Anthropic's knowledge-work-plugins repository), its global factory functions form Level 0 of a hierarchy that is 4 levels deep. They lead to five Level 1 services: `IAuthService`, `IMeetingService`, `ISettingService`, `INetworkConnectionHelper` and `ICustomizedUIMgr`. Of these, `INetworkConnectionHelper` is a leaf, with nothing below it, and `ICustomizedUIMgr` is the service for Custom UI Mode.